**Why "process this data" is a poor test**

A prompt as bare as "process this data" is too vague for its result to reveal anything useful about a skill. People asking for help tend to say where a file is, which columns matter and something about their own situation, for example that customers.csv is in their downloads and some rows lack emails. Writing test prompts with that realistic context is a guideline for evals, the structured evaluations used to check an Agent Skill.